Sand and Deep Burgundy belong to the four-color palette of Desert Rose, a theme defined in the theme-factory skill of Anthropic's anthropics/skills repository. Sand, with the hex code `#e8d5c4`, is meant for warm neutral backgrounds. Deep Burgundy, with the hex code `#5d2e46`, is listed in the theme file as supplying "Rich dark contrast".